"It rescued one question and dropped the next," reported a tester of an amateur-radio exam tutor. The C# backend had been set to let the Claude API pass declined questions to another model, yet one refusal still reached the screen.

That outcome matches the setting in use on the app's `client.Beta.Messages` call:

```csharp
Fallbacks = new Default(),
Betas = ["server-side-fallback-2026-07-01"],
```

In the Anthropic C# SDK, `new Default()` is the API's `"default"` form of server-side refusal fallback, a beta feature. It acts by refusal category. If the decline's category has a recommended fallback model, that model serves the request inside the same call. For any other category the refusal stands, so the tutor still needs a branch for `StopReason == "refusal"`. The feature is documented only for the Claude API and Claude Models on Google Cloud (Anthropic managed).